# Where Claude Tag responds in Slack, and to whom

Claude Tag is Claude working inside a connected Slack workspace. In channels, its reach has two conditions: it must have been added to the channel, and it must be addressed there. Administrators can narrow that further. The available controls cover who can invoke Claude, what changes in guest and Slack Connect channels, a version setting per scope, limiting Claude to chosen channels, delegating administration or a single channel's setup, and quieting or removing it.

## What produces a reply in a channel

Once the app is in a channel, three things can lead to a response. An @-mention guarantees one. A message with no mention may also get a reply when Claude judges that a reply is warranted. After a thread becomes active, Claude follows the replies posted in that thread.

## Who may address it by default

Anyone in such a channel can address Claude Tag unless an Owner restricts access. The Team and Enterprise plans each have one access toggle, and it is off by default on both. In that state, every person in the connected Slack workspace can use Claude, including people with no Claude account.

## Direct messages

One-to-one DMs are a surface of their own, separate from channels. When a member has connected a Claude account, their DM runs on that member's own account. When a member hasn't connected one, the DM can bill to the organization while the access toggle is off. Group DMs follow a different rule: the work done in a group DM bills to the organization.